The text "Anthropic could not assume the verify role", at the start of the first `message` in `failed_checks`, calls for three checks in sequence when activating Amazon S3 External Storage through the Admin API (Enterprise Frontier Safeguards, beta):

1. See whether a new bucket's IAM roles have fixed names, such as `anthropic-efs-ingest`. If so, delete the External Storage, register a new bucket name, and use the setup file from Anthropic.
2. Otherwise, confirm that your setup was created from that setup file.
3. Check whether an AWS organization policy is blocking Anthropic.